`has_error=True` narrows the Python SDK's deployment run listing to failed attempts. In Claude Managed Agents (beta), a deployment run records one trigger of a scheduled deployment, and `client.beta.deployment_runs.list` iterates over them for a given `deployment_id`. With the filter on, `run.error.type` and `run.error.message` explain each failure. Without it, all runs are returned, and `run.session_id or run.error.type` summarizes each outcome.

```python
for run in client.beta.deployment_runs.list(
    deployment_id=deployment.id,
    has_error=True,
):
    print(run.created_at, run.error.type, run.error.message)
```